**One list of trusted gardening sites**

A plant-care app lets Claude research pests online, restricted to a handful of horticulture sites. The developer attaches that site list to every Messages API request through a helper function. She is migrating the agent and wants to state the restriction in one place.

Claude Managed Agents (beta) keeps four web search and web fetch settings from the Messages API under the same field names: `allowed_domains`, `blocked_domains`, `max_content_tokens` and `user_location`. What changes is their location. They are set once, on the `web_search` and `web_fetch` entries of the `configs` array in the agent toolset (`agent_toolset_20260401`), instead of on every request. Her site list becomes `allowed_domains` there, and the helper can go.

Some SDKs spell the names differently. Java and PHP use `allowedDomains`, while C# and Go use `AllowedDomains` and `Configs`.